**`registryType` in `server.json`**

`registryType` is a field on each entry of the `packages` array in `server.json`, the file that describes a Model Context Protocol (MCP) server to the MCP Registry (currently in preview). It names the package type. The value is `"npm"` for npm packages, `"pypi"` for PyPI packages, `"nuget"` for NuGet packages and `"cargo"` for Cargo (Rust) packages. A PyPI entry looks like this:

```json
{
  "packages": [
    {
      "registryType": "pypi",
      "identifier": "database-query-mcp",
      "version": "1.0.0",
      "transport": { "type": "stdio" }
    }
  ]
}
```